"Building AI agents for the enterprise," a guide that Anthropic announced on April 30, 2026, offers best practices for upskilling employees with AI that reflects how their organization actually works. It gives examples of how organizations can compress information-dense processes without sacrificing human-in-the-loop judgement and expertise. It also provides guidance for building new product capabilities that generate revenue, not just reduce cost.